**Making sure the client uses your flagged message token**

After CLI sign-in or Workload Identity Federation setup on Claude Platform, the CLI and the SDK pick up the `flagged_messages:read` token from those settings. That is why Python code for a message read in the Safety Cases API (beta, part of the Compliance API) builds the client with no key:

```python
client = anthropic.Anthropic()
```

Certain environment variables take precedence over that token, so clear every such variable before reading. Two to unset by name are `ANTHROPIC_API_KEY` and `ANTHROPIC_AUTH_TOKEN`.